`thinking_delta` events, the Claude API stream events for a thinking block's text, are irregular in both content and size. One with an empty string can occur in a block that also carries text, so it isn't evidence that the block is empty. Sizes fluctuate as well: large chunks of thinking text can land between smaller ones, a result of the stream processing content in batches.